A remote MCP server in a Claude plugin is one that uses `http` or `sse` with a fixed URL. Claude Code loads it. Cowork loads it too, and you connect it under **Connectors** on the plugin's page. In chat on claude.ai, the desktop app, and the mobile apps, the server is listed under **Connectors** on the plugin's page and starts working only after you add or connect it there.